**Headers-only bootstrap for Claude Desktop: what happens if my server returns 401 or 403?**

With `bootstrapHeaders` or `bootstrapHeadersHelper` supplying the authentication, either status makes Claude Desktop throw away the cached helper output. The helper then runs again on the next fetch, whether that is a background check or a relaunch. The rest depends on timing:

- **On a background check,** the app keeps the configuration it is running and tries again at the next check, with no prompt.
- **At launch,** the app also shows a sign-in prompt. That sign-in can succeed only if your bootstrap server implements the device-code grant.

Because a headers-only server has no such grant, reserve `401` and `403` for credentials that are genuinely unusable.